**Q: I've written a few MCP servers, and a thin wrapper usually maps one tool to one endpoint. Why does the Managed Agents quickstart add `wait_for_idle`?**

It bridges two communication styles. MCP is request/response: a client calls a tool and gets a result back. A Claude Managed Agents turn, by contrast, completes over SSE (server-sent events), as a stream. Something therefore has to follow that stream until the session goes idle, and it has to do so inside a tool call so that the client receives the reply as a result. In the `managed-agents/mcp-server-typescript` quickstart from Anthropic's claude-quickstarts repository, `wait_for_idle` does this job. It is the only shim among the nine tools; the other eight are direct endpoint wrappers.